Before launching a wine-pairing bot, a developer hunts for a version of `claude-opus-5-6` with a date on the end, worried that the short name will quietly change underneath her tuned prompts.

No longer form is needed. Every Claude model ID is a pinned snapshot, meaning a fixed version, and that includes the dateless IDs used from the 4.6 generation on. `claude-opus-5-6` and `claude-sonnet-5-6` are each their own snapshot, and each one's Claude API alias simply repeats the ID.

Her instinct comes from older naming. For models before the 4.6 generation, the alias is a convenience pointer that resolves to a dated ID, so the short and long names are different strings. With Claude Opus 5.6 she sends `claude-opus-5-6` as written and is already pinned.